An engineering manager at an investment firm has two questions after her team starts using AI tools. When an agent produces a result, she wants to see how it got there. When several developers use Claude Code, she wants to know which person the activity belongs to and whether it runs in a contained space. According to Anthropic's guide "The AI investment firm," agents log the reasoning behind what they produce, which addresses her first question. For the second, the guide says Claude Code runs with per-user attribution, tying activity to the individual user, and with sandboxing, meaning an isolated environment. Both points belong to the guide's control "Everything is recorded," which also has prompts and responses going to the firm's compliance archive.